**We have a lot of people on Claude Enterprise. Am I going to have to remove their Standard/Premium seats and re-invite each one onto the new seat?**

No, seats don't have to be reissued. When Anthropic migrates your organization, each Standard or Premium seat converts in place to a Claude Enterprise seat. You won't need to send invitations again, and you won't need to take seats away by hand and add them back. What is still asked of admins is verification after the flip, for example confirming the seat count in Organization settings → Billing and spot-checking assignments in Organization settings → Members.